Participants in a Zoom Video SDK session see an application's custom video once it is passed to `IZoomVideoSDKVideoSender::sendVideoFrame()`. That call needs a sender, which arrives earlier through `IZoomVideoSDKVideoSource::onInitialize()`, and it needs frames already converted to YUV420 (I420) from a file, a camera or generated imagery. The Zoom plugin's Windows example Send Raw Video, in Anthropic's knowledge-work-plugins repository, calls this chain the video injection flow.

```cpp
void onInitialize(IZoomVideoSDKVideoSender* sender,
                  IVideoSDKVector<VideoSourceCapability>* support_cap_list,
                  VideoSourceCapability& suggest_cap) override;
```